**Choosing which Claude Tag limit to set**

To cap one Slack channel, open its row in the per-channel spend table and set an amount there. This works even when the channel has no scope of its own, and the organization's cap still applies on top. To cover each channel that lacks such an amount, use the **Default spend limit**. To bound the total across all channels, use the organization-wide limit. All three Claude Tag spend limits are on the usage page at `claude.ai/admin-settings/usage/claude-tag`.